**I'm a PM scoping our switch from Claude Sonnet 5.5 to Claude Opus 5.6. Engineering lists "prompts" and "output limit" as tasks. Are those real or padding?**

Both are real. The Claude Opus 5.6 migration checklist has every team revisit its output token limit, the cap on how many tokens a response can use, and review its prompts, regardless of the starting model. From Claude Sonnet 5.5 there's also an item to handle thinking blocks in every response and budget for their tokens. For the prompt work, Anthropic's guide "Prompting Claude Opus 5.6" covers what to change. Any change to `system` or `tools` should be applied in new conversations; applying it in a running one might mean dropping the failing blocks.